If Claude Code's default auto mode environment entries disappeared after you accepted a generated draft, check whether you chose to replace the `environment` list. Replacing drops the `"$defaults"` string, which is what keeps the default entries, and you restore them by adding that string back in `~/.claude/settings.json`. Choosing to add leaves an existing `"$defaults"` entry in place. Rules you wrote survive both options. The add-or-replace question is the first thing `/auto-mode-setup` asks when that settings file already contains `autoMode` entries.